A Claude Desktop SSH session that lands on the outer machine when you expected a container points to how the `~/.ssh/config` entry gets in. Entries that enter the container through `RemoteCommand` leave the session on whichever machine `ssh` logged in to. To work inside a container with no published SSH port, the setting to use is `ProxyCommand`.